**Moving an older agent harness to Claude Fable 5.2**

*Our agent prompts and the harness that runs them were built for earlier Claude models. What should I review before switching to Claude Fable 5.2?*

Your situation is one of the topics in Anthropic's guide "Prompting Claude Fable 5.2", which also covers Claude Mythos 5.2: it addresses prompts and harnesses designed for earlier models. The other differences from earlier models are effort calibration, finishing long tasks, approvals, code ownership, user-facing progress updates, subagent delegation, caution that builds up, final reports, and safeguard refusals. That makes ten areas to check your prompts against. Start with the Fable 5.2 guide, then apply the general techniques from "Prompting best practices".